# Incident write-up: screenshots vanished after a move to a model gateway

**Background.** A team ran a bug-triage agent on self-hosted Claude Managed Agents, the version of Managed Agents that runs on your own server. Among the optional features found only on a self-hosted server is the choice of inference provider: model calls can go to the Claude API, to a cloud provider, or to a model gateway that you operate. The team began on the Claude API and later routed calls through its own gateway under an internal model ID.

**Symptom.** Testers attached screenshots to user messages with a `url` source. After the switch, the images stopped loading.

**Cause.** A `url` source in a user message loads when the server calls the Claude API with no model gateway in between. In every other setup, the model receives the URL alone and not the content behind it.

**Fix.** The client now sends each screenshot with a `base64` source. Documents such as log excerpts can use either `base64` or a `text` source.

**Related changes made during the review.**

- *Async tools.* On a self-hosted server, an agent that has async tools issues every call itself and writes no script for them. Sessions should be created without async tools when the server uses a model gateway or Amazon Bedrock in AWS GovCloud, so the team removed them from its sessions.
- *Session budgets.* A budget is measured against the server's own prices, which start out as Anthropic's list prices as of the installed release. Using a budget with the team's own model ID required setting custom prices. The same step would be needed to count running time.